**Q: Can't find a way to pull rate-limit reports or list API keys via the Admin API on Claude Platform on AWS. Missing permission on my side?**

Permissions aren't the cause; those endpoints don't exist on that platform. Claude Platform on AWS supports four groups of Admin API endpoints: workspaces, CMEK (customer-managed encryption key) external keys, telemetry destinations, and usage and cost analytics (beta). Unavailable are members, workspace members, invites, API keys, rate-limit reports, and the legacy usage and cost reports. Note the split around workspaces: the workspace endpoints work, while the workspace member endpoints don't. For the groups that do work, sign requests with your AWS credentials through Amazon's gateway, since Admin API keys and OAuth tokens aren't accepted there.